To kick off a deal in the corporate-legal plugin of Anthropic's Claude for Legal, a user adds the `--new-deal` flag to the plugin's setup command. The flag is optional. The command it belongs to performs the house cold-start, the interview that is the first thing to run in the plugin, and its name is `/corporate-legal:cold-start-interview`.

```
/corporate-legal:cold-start-interview
/corporate-legal:cold-start-interview --new-deal
```